SAST and SCA are two of the scanning types supported by the Snyk Security plugin in the Claude marketplace. SAST stands for Static Application Security Testing, and the plugin's listing says it analyzes source code for security vulnerabilities. SCA stands for Software Composition Analysis, and its job, according to the same listing, is to detect vulnerabilities in open source dependencies.